**Do events passed at session creation follow different rules from events I post afterwards? I want to reuse one message builder for both paths.**

One builder works. In Claude Managed Agents, each entry in a session's `initial_events` array is handled exactly as if you had posted it to the send-events endpoint immediately after creating the session, and the per-event content rules are the same on both paths. The platform validates and persists every event in list order, gives each a server-assigned ID, and finishes this before the create response returns. A message with background listed ahead of a message with the task is stored in that order.

The create path is narrower in which types it takes: only `user.message` and `user.define_outcome`, up to 50 events.